**Q: How many times does `max_tokens` get applied when Claude calls five tools in a row to answer one user message?**

Once per request. On the Claude API, a tool loop counts as a single assistant turn no matter how many requests it needs. A user message that carries tool results continues that turn, and the turn ends only when Claude delivers its full response. If your five tool calls happen one after another, you send a new request after each result, and each request is held to `max_tokens` by itself. The parameter therefore puts no ceiling on the turn's combined output. When you want Claude working toward a figure for the entire turn, the feature for that is a task budget, which gives Claude a target.